**Q: How does Claude locate the plant's configuration when the data-consolidate skill in Claude for Manufacturing starts?**

The skill tells Claude to find the plant setup first, using a shared script in the plugin:

```
python3 -I <this skill's folder>/../../shared/scripts/plant_setup.py find
```

The placeholder stands for the folder that holds the data-consolidate skill. Claude is to run the command from the task's own folder, and the instruction is explicit that it must never `cd` into the plugin.

After that, Claude does the script's `setup_page_first` step, reads the profile at `profile_path`, and reads any rate at `rates_path`. The skill points to `shared/replies.md` for how this is handled.